A solo developer is on a train with only her phone when she learns that her Python project's tests are failing. She opens a Claude Code cloud session from the Claude mobile app and looks for a button or terminal to launch the suite.

In a cloud session, she runs tests by asking Claude in the prompt, and Claude runs them in the session's VM. A request like "fix the failing tests in `tests/`" covers a one-time repair, while "run pytest after each change" sets a routine for the task.

Test runners that ship with the pre-installed toolchains work without additional setup, so pytest is ready for this project and cargo test is ready for her Rust one.

Cloud sessions are available on Pro, Max, Ultra, and Team plans, and for Enterprise users with a seat that includes Claude Code.